`token_lifetime_seconds` is a lifetime setting on the federation rule in Claude API Workload Identity Federation (WIF), separate from `expirationSeconds` on the pod's projected token. In Anthropic's example Kubernetes setup the rule sets it to 3600, next to an OAuth scope and a workspace:

```json
"workspace_id": "wrkspc_...",
"oauth_scope": "workspace:developer",
"token_lifetime_seconds": 3600
```

The pod spec in that same example gives its projected service account token `expirationSeconds: 600`.